The `review-proposals` skill of Anthropic's `commercial-legal` plugin (anthropics/claude-for-legal repository) opens by telling Claude to load the playbook-monitor agent and run that agent's Step 5, which is the review and approval flow. It then covers the empty case: if no proposals file exists, or the file is empty, Claude is instructed to respond "No pending proposals. Playbook is up to date." and not proceed further.